**Keeping an organization's life sciences approval in Claude**

A Team or Enterprise organization that was already approved for verified life sciences access doesn't lose that approval when Claude Science moves from the standalone app into Claude. Enterprise admins also keep their role-based arrangement, since access still goes to the custom roles that had the program assigned. The program whose access transfers this way is the Life Sciences Verification Program (LSVP).